Projects are available on every Claude Cowork surface. From a project, a user can start either a chat or a Cowork session, and Claude uses the project's knowledge as context. Two limits apply. Projects tied to a local folder support Cowork sessions on desktop only. Cowork also won't change a project's contents, so the user has to add anything worth keeping to the project personally.